Before asking for a fillable PDF, it helps to settle who the respondents are, what data is wanted from them, what type of form suits the purpose, and whether particular sections or fields must appear. Those answers make up the task description that Claude works from when it creates an interactive PDF form. Written into the prompt, they tell Claude what to build, whether that is a registration form or a survey.